Ren is a part-time bookkeeper for a print shop. The week's pay has just been recorded in the ledger, and he wants to know what gets checked before he can trust it.

The payroll-prep skill in Anthropic's small-business plugin has a reconciliation check in its Books Sync reference. After posting payroll, Claude is to verify four things:

1. Total debits equal total credits.
2. Net pay in the entry matches the actual bank debit from the payroll provider.
3. Job-allocated hours sum to total paid hours, minus whatever went unallocated.
4. The period the entry lands in matches the pay date, not the period end.

The first three test the entry's balance, its agreement with the bank and its job hours. The fourth catches the month-end straddle, where a pay period ends in one month and is paid in the next.